An architect at a logistics company wants dispatch teams to share packaged instructions and scripts that teach Claude their routing procedures. The security lead asks, "Is this safe?", and the meeting stalls because half the room is discussing the platform and the other half is discussing one contractor's folder.

These packages are Agent Skills, and deploying them in an enterprise raises two distinct questions. The first is whether Skills are safe in general, which is a matter of platform-level security considerations. The second is how to vet one specific Skill.

For the contractor's folder, the second question is the relevant one. Before approving deployment, the architect rates the Skill with a risk tier assessment, checking indicators such as code execution, network access and hardcoded credentials, each with a concern level. A reviewer also completes the review checklist, which begins with reading everything in the Skill's directory.